A clinical professor spent last summer writing a long handbook and dreads typing its contents again just to configure software.

Anthropic's legal-clinic plugin (claude-for-legal GitHub repository) is meant to spare her that. Its setup skill, `cold-start-interview`, tells Claude to assume that the answer already exists somewhere. When a question concerns something probably written down, such as a company description, playbook, escalation matrix, style guide, handbook, jurisdiction list or matter portfolio, Claude is to ask for a link or a paste before asking her to recall it from memory.

For anything longer than a sentence, the default request is: "Paste a link or a doc, or give me the short version". She can therefore supply the handbook itself or summarize it briefly. The skill gives its reason bluntly: "An interviewer who makes people re-type what they've already written has failed the first job of an interviewer."